A software lead at a logistics firm in Rotterdam has a prototype that uses an AI model, and her manager wants to know what it would take to run something like it for real customers. She is looking for a technical session that she can watch when her schedule allows.

"Building with Claude in Europe: Agent Fundamentals" fits that need. It is an on-demand webinar from Anthropic and Mesh-AI, described as a technical deep-dive into building production-ready AI agents with Claude. Its listed scope has three parts: the fundamentals of agentic AI, real-world deployments across European customers, and how to evaluate and deploy agents safely, at scale. The featured speakers are Adriaan Engelbrecht (Applied AI at Anthropic) and Steve Bryen (CTO at Mesh-AI). The webinar is hosted among the resources on claude.com.